**Review Notes on a Draft Summary of Claude's Data Protection**

A writer drafted four sentences about how Anthropic protects Claude users' personal data. Each needs a correction.

**Draft:** "Anthropic's Privacy Center article on protecting Claude users' personal data applies to every Anthropic product."
**Note:** That article is about consumer products such as Claude Free, Pro and Max, and about Claude Code when accounts on those plans use it. Claude for Work and the Anthropic API are commercial products, and a separate article covers them.

**Draft:** "Consumer data from the EEA or UK never leaves those regions."
**Note:** Anthropic operates globally and may process data in different countries where it or its partners operate. The accurate statement is that transfers outside the European Economic Area (EEA) or the UK are protected through adequacy decisions and Standard Contractual Clauses (SCCs).

**Draft:** "Anthropic decides which countries are adequate, and SCCs are signed with each user."
**Note:** Both halves are wrong. Adequacy decisions cover transfers to countries that the European Commission recognizes as having adequate data protection standards. SCCs appear in the legal agreements that Anthropic has with its partners, where they ensure that appropriate data protection standards are in place.

**Draft:** "The published list is the complete set of Anthropic's security measures."
**Note:** Anthropic uses a variety of industry-standard measures to protect consumer users' data and presents them under two headings, system security and organizational security. The named items are examples of what it uses, so the sentence should say that the measures include those items and are not limited to them.